**`OfBetaManagedAgentsAgent` or `OfBetaManagedAgentsAgents`? (Go SDK)**

*Two repos at work start Claude Managed Agents sessions, and they spell the union field differently, one with a trailing "s". Is one a typo? And why use it over `OfString`?*

Neither is a typo. Go SDK 2.16.0 and earlier name the field `OfBetaManagedAgentsAgents`, and newer releases name it `OfBetaManagedAgentsAgent`. Check which SDK version each repo uses.

The field is one of two ways that `anthropic.BetaSessionNewParamsAgentUnion` can name a session's agent. `OfString` carries only the agent ID. The typed variant is for sessions that need a specific version of the agent:

```go
// ID only
anthropic.BetaSessionNewParamsAgentUnion{OfString: anthropic.String(agentID)}

// Specific version
anthropic.BetaSessionNewParamsAgentUnion{
    OfBetaManagedAgentsAgent: &anthropic.BetaManagedAgentsAgentParams{
        ID:      agentID,
        Version: anthropic.Int(pinnedVersion),
    },
}
```